**The previous team's eval cases look tidy and well labelled. Can't I judge their quality just by reading the repo?**

Reading gets you part of the way. Before reusing an eval set for a Claude-powered app, audit all three parts: the cases, the runner that executes them, and the grader that scores the outputs. Two questions remain that should go directly to the app's owner instead of being inferred from files.

The first is whether the inputs still represent real traffic. The second is where the expected outputs came from: written by a human, verified by a human, or produced by a model, and if a model, which one. That last answer matters because expected outputs taken from a model you are comparing make reference-match scoring reward imitation of that model.